The developer of a real-estate listing generator switched its Claude Haiku 4.5 calls on Amazon Bedrock from worldwide routing to one fixed geography, and similar traffic now costs more. The increase is expected. For Claude 4.5 models and beyond (starting with Claude Sonnet 4.5, Haiku 4.5 and Opus 4.5), regional endpoints, which tie routing to specific regions, include a 10 percent premium over global endpoints. On Claude Models on Google Cloud (Google managed), the premium applies to regional endpoints and also to multi-region endpoints, which route dynamically within a geographic area. Usage costing $200 on a global endpoint would therefore cost $220 on a regional or multi-region one. If the listing tool has no reason to fix its geography, a global endpoint avoids the premium. The first-party Claude API, by comparison, is global by default.